The output template of growth-pulse, a skill in Anthropic's Small Business plugin, counts a deliberate "don't do anything yet" as a real recommendation. Its made-up worked example shows one as the third action: "Hold paid-social spend where it is." In that example the channel is performing well, but the advice is not to scale yet, because one more month of data will show whether USD 18 per lead holds at higher volume.